The dollar figure in a `/usage` report's running totals is a local estimate that Claude Code derives from token counts, so it shouldn't be shown as what the plan bills. In the TypeScript Agent SDK that figure is `total_cost_usd` in the `session` object of `SDKUsageReport`, next to `total_api_duration_ms`, `total_duration_ms`, `total_lines_added`, `total_lines_removed` and `model_usage`, which maps each model name to a `ModelUsage` entry. One ledger feeds both these totals and the `total_cost_usd` and `modelUsage` fields of `SDKResultMessage`. For server-reported usage-credits spend, read `extra_usage` instead. `SDKUsageReport` is experimental and needs Agent SDK v0.3.273 or later.